The `list_users` example in SEP-2106 (Model Context Protocol proposal, created 2026-01-06, Final) includes a sample tool response with two parts. `content` is an array holding one text block, and `structuredContent`, the structured output field, is a bare array with no wrapper object.

```json
{
  "content": [
    {
      "type": "text",
      "text": "Found 2 users: Alice (u1, alice@example.com) and Bob (u2, bob@example.com)."
    }
  ],
  "structuredContent": [
    { "id": "u1", "name": "Alice", "email": "alice@example.com" },
    { "id": "u2", "name": "Bob", "email": "bob@example.com" }
  ]
}
```

For interoperability with older clients, the SEP says servers using array `structuredContent` MUST also emit a `TextContent` block containing the serialized JSON.